A computational scientist at a biotech startup has raw counts stored, batches annotated and genes filtered. Now he must tell the integration model where those things live and decide how large the model should be.

In `scrna_integration.md`, a reference of the scvi-tools skill in Anthropic's bio-research plugin, this takes two calls for scVI, the unsupervised batch correction model:

```python
scvi.model.SCVI.setup_anndata(
    adata,
    layer="counts",
    batch_key="batch"
)

model = scvi.model.SCVI(
    adata,
    n_latent=30,
    n_layers=2,
    gene_likelihood="nb"
)
```

The first call registers the data with scVI, naming the layer that holds counts and the column that holds batch. The second creates the model. `n_latent` is the number of latent dimensions, 30 in this example. `n_layers` sets the depth of the encoder and decoder, 2 here. `gene_likelihood` is `"nb"`, meaning negative binomial, and the reference notes `"zinb"` as the alternative value.